Helen, a bookkeeper, is at her office computer with a browser open and wants to close her Claude account completely. She has been hunting for the right button.

On the web, the path runs through the account settings:

1. Go to claude.ai and click your initials or name in the lower left corner.
2. Select "Settings," or go directly to Settings > Account.
3. Click "Delete account" and follow the prompts.

Helen should know that deletion is permanent: her conversations, projects and saved data become inaccessible and the account can't be restored, so any export should happen first on web or desktop. If she is on a Pro or Max plan, she needs to cancel the subscription and let it lapse before deleting. If her case requires contacting support, her account settings will say so.